Contacts, keys and limits are the three Pix subjects that have a named tool on one Claude marketplace listing. For contacts the tool is `pix_contacts_list`, for keys it is `pix_keys_list`, and for limits it is `pix_limits_get`. No other tool name on that listing starts with `pix_`. The three belong to the PicPay plugin on claude.com.